**When the limit looks smaller than the model's window**

Lucía runs long document reviews on `claude-opus-5-5`, which has a 1M-token context window by default. She hard-coded one million as the denominator of her progress bar, and sessions compact long before the bar fills. Sessions on that model compact near 400K tokens by default.

The Python Agent SDK supplies the right denominator. In the `ContextUsageResponse` from `ClaudeSDKClient.get_context_usage()`, `totalTokens` is the session's current context usage, and `maxTokens` is the window that this usage is measured against. That window is the model's context window, or the lower auto-compaction window when one applies.

```python
def fraction_used(usage):
    return usage["totalTokens"] / usage["maxTokens"]
```

Despite its name, `rawMaxTokens` carries the same value as `maxTokens`. Lucía can't read it to recover the model's full window when a lower compaction window applies.